Inheriting an eval is convenient, and a new hire on a Claude-powered ski-resort concierge plans to start tuning its snow-report instructions right away. A script prints one overall score, and he has never checked how that score is produced.

Eval hill-climbing, the loop of changing a Claude app and re-running a fixed eval, only pays off on an eval that can be trusted. Two defects are the ones to rule out. The mechanism being tuned may be disconnected, so that his edited instructions never reach the app the eval exercises. Or the headline number may be aggregated wrongly. Climbing on either means improving an artifact and shipping nothing.

Before round one, he proves both points: that the snow-report instructions are really wired into what the eval runs, and that recomputing the headline from the raw per-case results reproduces the printed score.